**Consistent filtering across MCP event delivery modes**

A client that polls for an emitted event type should see events filtered and shaped just as a push or webhook subscriber would. SEP-3415 (Model Context Protocol Events Extension, 2026-10-05) achieves this in its non-normative guidance for server SDKs. For emit-only event types, `events/poll` is answered from a ring buffer of emitted events, and each read passes through the two author-written hooks used for broadcast emit: `match` for filtering and `transform` for payload shaping.